**`egressProxyUrl` and `egressProxyPacUrl`**

`egressProxyUrl` holds a proxy server URL, and `egressProxyPacUrl` holds a proxy auto-config (PAC) URL. Both are string keys that Claude Desktop added to managed configuration in v1.44121.1 (2026-09-02). The app reads them from device management or a local configuration file only, and a value served by a bootstrap URL is not applied. In JSON they sit under `workspace`:

```json
{
  "workspace": {
    "egressProxyUrl": "<string>",
    "egressProxyPacUrl": "<string>"
  }
}
```